To run an agent on a recurring clock, a Claude Managed Agents user needs no external scheduler, because the platform accepts a cron expression and a timezone itself. The call is `POST /v1/deployments`, and the object it creates is a scheduled deployment. The feature was easy to miss at first: the author of cma-primitives.md in anthropics/launch-your-agent recorded being misled by a 404 on the `/deployments` documentation path. The correct place to read about it is `/managed-agents/scheduled-deployments`.